Before processing protected health information (PHI) with a Claude Code or Cowork feature, a member of a Claude Enterprise organization under the HIPAA configuration needs more than proof that the feature works. Some features are usable while lying outside Anthropic's Business Associate Agreement (BAA). Anthropic therefore reports two values per feature, "Availability" and "Coverage under your BAA," and both have to be read. PHI belongs only in features whose coverage value is Covered.